As of September 29, 2025, a developer looking for Anthropic's best model for coding and for complex agents was pointed to that day's new release. The same model was said at the time to have the highest intelligence across most tasks. Its name is Claude Sonnet 4.5.